**`.authorizationToken(...)` on `ResourceUpdateParams.builder()`**

Setting `.authorizationToken(...)` on a `ResourceUpdateParams` builder supplies a new GitHub token for a repository already mounted on a Claude Managed Agents session. The Anthropic Java SDK sends it with the beta call `client.beta().sessions().resources().update(...)`, which rotates the token on the existing session. Below, `repoResourceId` is obtained by listing the session's resources, whose first entry is the repository.

```java
import com.anthropic.models.beta.sessions.resources.ResourceUpdateParams;

var listed = client.beta().sessions().resources().list(session.id());
var repoResourceId = listed.data().get(0).asGitHubRepository().id();

client.beta().sessions().resources().update(repoResourceId, ResourceUpdateParams.builder()
    .sessionId(session.id())
    .authorizationToken("ghp_your_new_github_token")
    .build());
```